**My understanding is that Zoom's REST API and its SDK join flows want different credentials. Am I right?**

Yes, as a rule of thumb. The token troubleshooting guide in the Zoom plugin for Claude says REST calls generally need OAuth access tokens, and whether that means a Server-to-Server (S2S) token or a user-based one depends on the endpoint. Joining through an SDK is different: those flows need an SDK JWT/signature, and in some cases product-specific tokens as well. The guide presents this as a general rule, with the word "generally" on the REST side, so it still has you confirm the exact endpoint and its requirements rather than relying on the rule alone.